During a busy bid season, three estimators at a construction company tell their office manager, Rosa, that they need more Claude usage than they have. She has been noting the requests on sticky notes and has no clear picture of what the company has already bought.

Rosa administers the company's Claude Enterprise organization, and usage credits are the feature that covers this. Claude Enterprise administrators can buy usage credits, track them, and review members' requests for more. The estimators' requests become something she reviews in Claude Enterprise, and tracking shows her where the credits stand before she buys additional ones.

As more teams join, Anthropic also suggests configuring usage guardrails to manage consumption. Its guidance on usage limits and best practices gives members tips for staying within limits and making conversations more efficient.